# Review: team setup notes for publishing Claude Code artifacts from a file share

The draft notes under review:

```text
Windows:      start claude, then run /add-dir on the mapped Z: drive
macOS/Linux:  publish from /net/<host>/page.html
```

**Overall.** The goal is to let Claude publish an artifact, through the Artifact tool, from a file on the team share. Neither line achieves it. Claude Code refuses a path that names a network host, and the Artifact tool result shows:

```text
Not published: that file is on a network share. Publish a file from this session's folders instead.
```

**Comment on the Windows line.** A `\\server\share` path is refused unless it sits under a mapped network drive that was passed at launch with `--add-dir`. The timing matters: adding the drive with `/add-dir` after the session has started isn't enough. Replace the line with two PowerShell commands, the first to map the share to a drive letter and the second to start Claude Code with that drive:

```powershell
net use Z: \\server\share
claude --add-dir Z:\
```

With this launch, Claude can publish files from that drive.

**Comment on the macOS and Linux line.** `/net/<host>/page.html` is an automount path, which is the form Claude Code refuses on those systems. The notes should tell people to mount the share at a directory, for example one under `/mnt` or `/Volumes`, and to publish from the mounted path.

**Verdict.** Changes requested on both lines.